**Handoffs between models: which thinking blocks Claude Fable 5.2 sends and receives**

A thinking block is the part of an assistant turn that holds the model's reasoning. When a Claude API conversation changes models, each thinking block already in the history is usable only if the model running the next turn can read it. For Claude Fable 5.2 and Claude Mythos 5.2, the outcome depends on direction.

| Handoff | Reasoning |
| --- | --- |
| Most models, including Claude Fable 5.1, to Claude Fable 5.2 or Claude Mythos 5.2 | Kept |
| Claude Opus 5.6 or Claude Sonnet 5.6 to either 5.2 model | Dropped |
| Claude Fable 5.2 to Claude Mythos 5.2, or the reverse | Kept |
| Either 5.2 model to Claude Opus 5.6 | Kept |
| Either 5.2 model to any other model, including Claude Fable 5.1 | Dropped for those turns |

Claude Opus 5.6 appears on both sides with opposite results. It reads what the 5.2 models wrote, but they lose its reasoning when a conversation arrives from it.

The last row applies to more than deliberate switches. A retry served by one of Claude Fable 5.2's permitted fallback targets is also a turn on a different model. Unless that model can read the blocks, the retry runs without Claude Fable 5.2's reasoning.

A drop caused by a model switch is silent. Moving from Claude Fable 5.2 back to Claude Fable 5.1, for example, produces a successful response: the API removes the unreadable blocks itself and charges nothing for them. Client code therefore has no filtering to do, and should send the entire conversation on each request while it switches models and switches back.